**Q: I assumed Claude API vaults only hold OAuth logins for MCP servers. My agent also calls an ordinary web API with a secret key. Am I out of luck?**

No, OAuth is only one of three options. When you call the beta endpoint `POST /v1/vaults/{vault_id}/credentials`, the body must include an `auth` object, and its `type` selects the kind of credential:

- `"mcp_oauth"` creates an OAuth credential for an MCP (Model Context Protocol) server.
- `"static_bearer"` stores a static bearer token to send to an MCP server.
- `"environment_variable"` stores a secret that is substituted into the agent's outbound requests.

For your web API key, use `"environment_variable"`. Each type has its own required fields, and that one needs `secret_name`, `secret_value` and `networking`.